An operations manager has inherited a Claude organization from a departing colleague and is writing a short timeline of how it was set up. One line is missing: when the primary owner agreed to the business terms.

The Claude Compliance API activity feed records such agreements as `user_consent_recorded` activities. Each one means that a user granted a consent for a specific entity, such as consumer health consent for an MCP server. Three fields are required: `consent_type`, which says what was consented to, plus `entity_id` and `entity_type`. When the organization's primary owner accepted the Commercial Terms, `consent_type` is `commercial_terms`.

```http
GET /v1/compliance/activities?activity_types[]=user_consent_recorded
```

She pages until `has_more` is `false`, picks out the activity whose `consent_type` is `commercial_terms`, and reads its optional `created_at` field if it is present.